**Need a default image size for our computer use config. Model is Claude Opus 4.8. Has anyone actually measured this, or is it guesswork?**

It has been measured. Anthropic's internal computer use testing shows that, for Claude Opus 4.8, sending images at 1080p provides a good balance of performance and cost, so 1080p is a sensible default for your config.

That recommendation is about balance, and other sizes work too. The model handles a range of resolutions up to a maximum of 2576px / 3.75MP. Workloads that are particularly sensitive to cost can drop to 720p or 1366×768, which still perform strongly. Run your own tests before you lock the value in, since the ideal settings depend on your use case.